**A search tool and a memory tool, labelled differently**

Arjun, a student building a study assistant, has two tools on his Model Context Protocol (MCP) server. One searches the web for articles, and the other saves and recalls notes between sessions. He is unsure how to describe how far each one reaches.

The MCP specification, version 2026-07-28, uses this very pair to illustrate `openWorldHint`, a boolean in a tool's `annotations` object (`ToolAnnotations`). The world of a web search tool is open, whereas the world of a memory tool is not. `true` means the tool may interact with external entities, and `false` means its domain of interaction is closed.

The search tool gets `"openWorldHint": true`, which is also the default. The memory tool gets `"openWorldHint": false`, which Arjun has to state. Both values are hints and are not guaranteed to match actual behavior.